**Starting an orchestrator with the answer already in hand**

An orchestrating agent on the Claude API stays small when it receives a finding instead of the raw data behind it. If it called a precedents search tool itself, the full claims ledger would land in its history. The Claude Cookbook instead runs the lookup once in a separate nested messages loop and formats the single-line result into the first message the orchestrator sees:

```python
opener = f"Precedents (from subagent): {extract}"
```

Here `extract` is the Python string returned by that nested loop, which is called a subagent.